A greenhouse-automation company's developer pastes an address from a teammate's notes into the configuration that links Claude to the sensor tools: `Sensor.Search: 10.0.12.7/mcp`. Several parts of that line break the rules for a route in a Claude Enterprise MCP tunnel, where a route maps a name to an MCP server's internal URL.

The name may contain lowercase letters, digits, and hyphens, so the capitals and the dot have to go. The URL takes the form `scheme://host:port`, which means adding a scheme and a port and dropping the `/mcp` path. In the Helm `values.yaml`, a valid entry looks like this:

```yaml
gateway:
  config:
    routes:
      search: http://10.0.12.7:9000
```

The tunnel stack needs at least one route. If the URL begins with `https://`, the proxy settings must also have `include_system_cas` or a mounted `ca_file`.